**The `doctor` check as a gate for the final egress change**

The tunnel client's `doctor` command shows how the client of a Claude Enterprise MCP tunnel connects to Anthropic. On a running Helm stack, its result decides when to make the second egress policy change, which removes the pods' direct route to Anthropic. Make that change only after every gateway pod is shown to use the HTTP forward proxy, because a client that connects directly loses its connection once the route closes. Replace `<pod>` with each pod's name:

```bash
kubectl -n mcp-tunnel exec <pod> -c tunnel-client -- \
  /tunnel-client doctor --config /etc/tunnel-client/config/tunnel-client-config.yaml
```